**We have a process that only one person really knows, and she's about to hand it off. What in Claude's Operations plugin helps get it written down?**

Use `process-doc`, the skill in the Operations plugin that documents a business process. It works with flowcharts, RACI, and SOPs (standard operating procedures). Your situation fits its listed uses closely. One is formalizing a process that lives in someone's head, and another is writing an SOP for a handoff or an audit. A third is building a RACI to clarify who owns what. The plugin's example prompt for process documentation reads: "Document our end-to-end order fulfillment process with decision points and SLAs".